Two prospects on Kofi's list have come out with exactly the same score. He supplies office furniture, has one free hour this afternoon, and has to pick between a law firm that announced a new location last week and a clinic that did the same last quarter.

The lead-finder skill in Anthropic's Small Business plugin settles this by breaking ties toward signal recency. A signal is dated, sourced evidence that something is happening at a company right now, such as an expansion or a leadership change. When scores are equal, the more recent trigger ranks higher. In the words of the skill's scoring guide, "A trigger from last week beats one from last quarter."

The law firm therefore goes above the clinic on Kofi's list. Because the skill requires every signal to carry a date, the two triggers can be compared directly.